# How Claude consults the advisor in Claude Code

The advisor tool in Claude Code lets the session's main model consult a second, typically stronger model during a task. The tool is deprecated. It turns off on January 5, 2027 UTC for Claude subscriptions and Anthropic Console accounts, or January 20, 2027 UTC for Enterprise organizations billed through AWS Marketplace. On Claude Platform on AWS and Claude Models on Google Cloud (Anthropic managed), it turns off January 20, 2027 UTC with Claude Code v2.1.353 or later.

**Timing.** The user picks the advisor model, and Claude, running as a supported main model such as Sonnet 5.5, decides when to call it. No fixed rule triggers a call. Consultations tend to come before Claude commits to an approach, when an error keeps recurring, and before it declares a task done.

**Steering.** No setting caps advisor calls or forces one. The prompt is the means of influence: request a consultation as you would any tool, for example `consult the advisor before you continue`, or state in your instructions that Claude should consult more or less often.

**Display.** During a call, the transcript shows an `Advising` line with the advisor model's name. The line then reports one of three results:

- **Reviewed**: the advisor has reviewed the conversation. `Ctrl+O` opens the guidance when it is readable.
- **Declined**: the line reads `Advisor declined to advise on this request`. `Ctrl+O` shows the reason if one was given.
- **Unavailable**: the call failed, and the line reads `Advisor unavailable (<error_code>)` with the code that the call returned.

**Use of the advice.** Claude generally follows the guidance, though its own evidence can override a specific claim. When a recommended step fails on trial, or the file contents contradict the advice, Claude surfaces the conflict and adapts.